**Annotated entries in a Skill's API reference contents list**

Anthropic's sample contents list for an Agent Skill API reference file has five entries, two of which spell out their coverage in parentheses:

```markdown
# API Reference

## Contents
- Authentication and setup
- Core methods (create, read, update, delete)
- Advanced features (batch operations, webhooks)
- Error handling patterns
- Code examples
```

"Core methods" is annotated with the four operations it describes, and "Advanced features" names batch operations and webhooks. A list like this belongs at the top of reference files longer than 100 lines, where Claude sees it even during a partial read.